To override an earlier system instruction in a Claude Messages API conversation, a developer doesn't have to edit the original text. Conflicts resolve toward the more recent instruction. If the top-level `system` field says one thing and an instruction added later in the history says the opposite, the turns following the addition obey the addition. A second addition outranks the first in the same way. These additions are mid-conversation system messages, sent as `{"role": "system"}` entries in `messages` on models that support them, Claude Opus 5.6 among them.